**Scope of "How does Anthropic protect the personal data of Claude users?"**

The Anthropic Privacy Center article "How does Anthropic protect the personal data of Claude users?" describes data protection for Anthropic's consumer products, such as Claude Free, Claude Pro and Claude Max. Its coverage extends to Claude Code when Claude Code is used from an account on one of those plans. It does not address commercial products such as Claude for Work and the Anthropic API, which have a separate article of their own.